A junior developer who has just left a bootcamp uses Claude Code at his first job. The work gets done, but he learns little from it and keeps typing "explain why you did that" after each change.

The built-in Explanatory output style suits him. An output style is a saved set of instructions that changes Claude's role, tone and output format, and Explanatory adds educational insights between tasks. He selects it by name in `settings.json`:

```json
{
  "outputStyle": "Explanatory"
}
```

The `outputStyle` key is accepted in user, project, local and managed settings, so he puts it in his own user file, `~/.claude/settings.json`. Left unset, the key gives him Claude Code's default style. If he edits it during a session, Claude uses Explanatory from his next message.